Requests to `/v1/messages` with `thinking` are the ones covered by the data handling status of progress updates. That beta feature displays Claude's status notes between tool calls when `thinking.display` is `"updates"`. Subject to the restrictions on Covered Models, its status is eligible for zero data retention.